**Q: Can I forecast next quarter's Claude bill straight from the per-case costs of my model and effort comparison?**

Not as they stand, because they will overstate it. Costs read while walking through model × effort combinations are cache-cold: the prompt cache is per-model and the top-level effort setting shapes the rendered prompt, so you can't count on one combination reusing another's cache. Production cost comes out lower than the walk's reading by the cache rate.

You have two fixes. Warm the cache for each combination before measuring it, or leave the readings as they are and annotate them as cold so nobody takes them for production figures. Also note the billing basis, since a harness ledger may price cache reads and writes differently from the Claude API.